**"Prepare Combined Data": step 2 of scArches model surgery**

"Prepare Combined Data" is the second step of model surgery, the workflow for extending a reference model in the scArches (single-cell architecture surgery) guide of the scvi-tools skill in Anthropic's bio-research plugin. It writes a `dataset` column into `obs`, with "reference" for the reference AnnData and "query" for the new data. The two objects are merged with scanpy's `sc.concat`, and `X` is copied into a `counts` layer.

```python
adata_ref.obs["dataset"] = "reference"
adata_query.obs["dataset"] = "query"

adata_combined = sc.concat([adata_ref, adata_query])
adata_combined.layers["counts"] = adata_combined.X.copy()
```